**Checking a prompt before Claude sees it**

*I'm new to Claude Code hooks. Is there a place where my own script can look at what someone typed before Claude starts working on it?*

Yes, that is the `UserPromptSubmit` event. Hooks in Claude Code are handlers you define, such as shell commands or HTTP endpoints, that execute automatically at specific points in the lifecycle. A `UserPromptSubmit` hook runs when a prompt is submitted and before Claude processes it.

That timing suits three jobs. The hook can add extra context based on the prompt or the conversation, it can validate the prompt, and it can block certain types of prompts so that they are rejected.